Running fast on Claude Models on Google Cloud (Anthropic managed) became possible with version 0.3.352 of the Claude Agent SDK for TypeScript. The speed comes at the fast mode price, and on Fable it applies only to sessions that start on Fable or resume on Fable. A session opts in by including `fastMode` in its `settings`.